An MCP server for ticket sales went down while a concert promoter's agent was forecasting demand across a tour. The promoter's app saw an error on one helper, marked the forecast as failed, and offered a restart, although the job was still going.

What the app saw was a `session.error` in Claude Managed Agents (beta). It appears on the failing thread's stream when something the session depends on fails: the model, an MCP server, credentials, or billing. The forecast was a workflow run, a program the agent wrote to run many agents in threads, and a `session.error` doesn't end a run by itself.

The failure ends the run only if it makes one of the run's threads fail and the workflow lets that end the run. The result is then an error of type `program_error`. The app should keep tracking the run until its `workflow_run.status_ended` event and read `result` there.